**`key` and `private_key` must be JSON strings**

The `key` field (for `gcp_service_account_key` credentials) and the `private_key` field (for `oauth2_jwt_bearer` credentials) are sent as JSON strings when a credential is added to a bundle with the Claude Tag API, a beta on the Claude Enterprise plan. In a curl request whose body is a shell heredoc (`-d @- <<EOF`), this line converts the file `key.json`:

```bash
"key": $(jq -Rs . key.json)
```